Claude Mythos Preview rejects `"thinking": {"type": "disabled"}`. The model always thinks, so the Claude API answers that setting with a 400 `invalid_request_error`. To fix the request, leave out `thinking` and lower the effort level in `output_config.effort`. With `thinking` absent, Claude Mythos Preview runs in adaptive mode. A corrected request can carry this field in place of the disabled setting:

```json
{
  "output_config": {"effort": "low"}
}
```